Not everything shared with an AI has the same lifespan or reach. Part of it lasts no longer than the conversation in which it was shared, part of it persists within the product, and a small amount could travel further. This breakdown comes from the Claude Academy tutorial "What does AI know about me?"